The Anthropic and Rogo webinar "Building Long-Running Agents for Finance with Rogo and Claude" states its problem through an analyst's earnings season. An analyst who covers around 20 companies can't attend every call. Beyond the calls, the webinar's framing says, much of the remaining work is manual and repetitive, with coordinating across several parties and entering the same data again and again as its examples.